# How to report one day of Chat and Cowork unified usage per member

Chat and Cowork unified brings Cowork's features into claude.ai chat. Claude Enterprise organizations can read each member's activity under that mode from the Claude API's List User Activity endpoint, using a key with the `read:analytics` scope.

1. Request the day. Data typically lags by one day.

```bash
curl "https://api.anthropic.com/v1/organizations/analytics/users?date=2026-09-15" \
    -H 'anthropic-version: 2026-10-21' \
    -H "Authorization: Bearer $ANTHROPIC_API_KEY"
```

2. In each row, look for `chat_cowork_unified_metrics`, with its `chat` and `sessions` parts. It is omitted where the mode is not available.

3. For extended thinking, take `chat.thinking_message_count` and label it as covering chat messages only. Messages counted in `sessions.message_count` are left out, and no field in `sessions` counts thinking.

4. For files, take `chat.distinct_files_uploaded_count` and title the column "files linked to the user". Uploads count, and so do images returned by Claude's tools during its work. Long pasted text usually registers as a single file. Files that Claude delivers to the user in Chat are often included too, unlike in `chat_metrics.distinct_files_uploaded_count`.

5. For Cowork work, read the `sessions` numbers that are always present as numbers: `message_count`, `action_count`, `dispatch_turn_count`, `artifacts_created_count`, `connectors_used_count` and `skills_used_count`.

6. Allow for null in the other `sessions` fields: `distinct_connectors_used_count`, `distinct_plugins_used_count`, `distinct_session_count`, `distinct_skills_used_count`, `plugins_used_count`, and the file-edit group of `edit_tool_count`, `write_tool_count`, `notebook_edit_tool_count`, `multi_edit_tool_count`, `file_edit_count` and `sessions_with_file_edits_count`.